A plant biologist has three recurring annoyances. He retypes the same background about his drought-tolerance project at the start of every AI conversation, he falls behind on new publications, and he can't tell whether the latest model release changes anything for him.

Each annoyance matches something that learners build in "AI Fluency for Scientists (beta)," a Claude Academy course for life scientists. The first product is a workspace where Claude already knows the learner's research, so the repeated explanations stop. The second is an agent that finds new papers in the learner's field and delivers a report every week. The third is a benchmark of five tasks that shows whether a new model is better at the learner's own work. He builds these as he works through the course's 40 lessons, most of them hands-on exercises in Claude.